**What happens if I skip a tool in the computer toolset config, or misspell one?**

The two cases end differently. In the Claude API's beta Messages reference, `BetaComputerToolsetConfigs` is the object that configures each member tool of `computer_toolset_20260801`. Skipping a member is fine: every member is an accepted key, and a member whose key is absent runs with its defaults. An unrecognized key is another matter, because unknown keys are rejected rather than ignored. The reason given is that "the field set is this toolset version's complete member set." A misspelled name such as `zooom` matches no member, so it counts as unknown.